Wei's search code for a finance team already finds the report passage that matches a question, but it only prints the passage on screen. She wants Claude to write an answer from it.

What remains is the final step of retrieval-augmented generation (RAG): combining the user's question and the most relevant text chunk into one prompt for Claude. An instruction comes first, the question follows in `<user_question>` tags, and the retrieved chunk goes in `<report>` tags:

```
Answer the user's question about the financial document.

<user_question>
How many bugs did engineers fix this year?
</user_question>

<report>
## Section 2: Software Engineering
This division dedicated significant effort to studying various infection vectors in our distributed systems
</report>
```

Wei's application fills in both tagged parts for every query a user submits, which gives Claude the team's own document as context for its response.